# Why an older task in Claude Desktop opens read-only

On a Claude Enterprise plan, an older task that once ran on your own machine may open in a read-only state. This happens when an admin has turned off Cowork, either for the whole organization or for the role you hold. Without that change, work that previously ran locally remains on the same machine and can still be completed in Claude Desktop. These are the Cowork tasks that stayed on your computer, as distinct from tasks started where chat and Cowork are combined, which run in the cloud.